**Letting people know how long a draft lasts**

A theater's box office lets patrons hold group bookings through Claude, and its MCP (Model Context Protocol) server deletes unfinished bookings after 48 hours. Owen, the developer, keeps hearing from patrons who came back on the third day and were surprised to find nothing there.

Each booking has a handle, an ID that the server returns to Claude so later tool calls can find the record. When an MCP server deletes unfinished records after a set time, the time limit belongs in the description of the tool that returns the handle. Claude can then tell people how long they have. In Python, the description is the triple-quoted text:

```python
@mcp.tool()
def start_booking(name: str) -> dict:
    """Start a group booking. Returns a booking_id.
    Unfinished bookings are deleted after 48 hours."""
    ...
```

Owen puts the limit on `start_booking` because that tool hands out the `booking_id`.